A capacity-planning report at a weather-forecasting startup links Claude sessions to teams by matching email addresses, which is fragile. Claude's Compliance API provides a shared identifier instead. The `user_id` on each List Compliance Group Members record is the same `user_...` value accepted by the Activity Feed, the chat list and the remote session list. It also equals `user.id` on local session objects and on user-owned remote session objects. The local session list has no user filter, so the report matches those sessions on `user.id` after fetching them. Agent-owned remote sessions work differently: a human's ID appears in `started_by_user.id`, and only when one is recorded, so some of them will have no person to match. Reading group members requires a Compliance Access Key with `read:compliance_user_data`.